**New to user profiles here. When I ask for an enrollment link, what do I actually get back, and who is it meant for?**

You get a `BetaUserProfileEnrollmentURL` object. That is the return type of `POST /v1/user_profiles/{user_profile_id}/enrollment_url`, the Create Enrollment URL endpoint in the beta User Profiles API.

The object represents a URL that you hand to the entity the user profile stands for, so that this entity can enroll in a program. In other words, your application requests the link, and the end customer behind the profile is the one who receives it. The link leads to the Verification Portal and stops being valid at the object's `expires_at` time.

Create this kind of link from Claude Platform on AWS. On the Claude API, create an action URL instead.